Most checks on a shopping or merchant agent's turn need no judge, because the turn's events already hold the evidence. The name and arguments of each `tool_call`, a `tool_result` with `status` `blocked` and its gate in `reason`, the `ui` component names, the final `cart_update` or `change_update`, and the reply text can all be read by code (see `commerce_common/streaming.py`). For that scoring, the commerce-evals skill in anthropics/commerce-agents uses code graders on all `expected` keys other than `rubric`.